A deal lead is two days from presenting to her firm's investment committee. Everyone on her team likes the deal, and she worries that nobody has tried seriously to knock the idea down. Anthropic's guide "The AI investment firm" describes a use of Claude for this moment. Before a pitch or an investment-committee meeting, Claude can follow a red-team skill to argue the bear case against the team's own thesis. Red-teaming means deliberately taking the opposing side, and the bear case is the argument that the investment will go badly. The target is the thesis the team itself holds, so the deal lead hears the opposing argument ahead of the meeting. The guide groups this with deep research and diligence among its front-office use cases.